`organization_compliance_restricted` is an `error_code` that appears in `error.details` of a 403 response from the Compliance API's `GET /v1/compliance/apps/sessions/remote`. It means that an organization covered by the request, or the key's own organization, has compliance settings that do not allow its remote sessions (Cowork sessions in Anthropic-managed cloud environments) to be listed through the Compliance API. The response returns no sessions and does not identify the organization concerned.